**/triage-nda compared with a skill you save yourself**

`/triage-nda` is a skill in Claude's Legal plugin that sorts an incoming NDA by how much review it needs. It classifies the agreement as GREEN (likely standard), YELLOW (counsel review), or RED (full legal review). A skill you save yourself does a different job. One named `nda-first-review`, built from a review you did with Claude, runs the steps of your own playbook.